If `EnvironmentWorker` or the session tool runner handles tool calls in your Claude Managed Agents project, bring it up to date before letting the agent work while calls are still open. The SDK or `ant` CLI that creates the session should be on its latest version too, because earlier versions lack the field altogether. Both steps prepare the project for async tools, which a session turns on through `async_tools`.